**Prompt advice specific to Claude Sonnet 5.6?**

*Migrating Messages API code. Swapped the model ID. Anything model-specific to read about prompts?*

There's a dedicated guide named "Prompting Claude Sonnet 5.6", and its subject is what to change in your prompts for this model: https://platform.claude.com/docs/en/build-with-claude/prompt-engineering/prompting-claude-sonnet-5-6.

Reviewing prompts is a step on the Claude Sonnet 5.6 migration checklist whichever Sonnet or Haiku model you start from. Be careful about when the edits land. If you send thinking blocks from earlier responses back to Claude Sonnet 5.6, leave earlier turns, the system prompt, and tools unchanged. When migrating from Claude Sonnet 5.5 or Claude Haiku 5.5, apply any change to the system prompt or tools in new conversations. Try the revised prompts in a development environment before production traffic moves over.